Sometimes a colleague needs only one table or protein structure and not the conversation that produced it. Claude Science handles this with a link to a single result. On a computer, open the item inside the chat, then pick the audience after selecting **Share** above it. Some results offer no such control, among them SVG figures and, for people on individual plans, PDFs produced with LaTeX.